Two supports sit beside one task on a physics worksheet, and the department head checking it suspects that both do the same job. He wants a test for keeping one or both. The science reference of Anthropic's `k12-lesson-differentiation` skill caps embedded scaffolds, meaning supports printed on every problem or task such as organizers, sentence supports or hint text, at 1–2 per task, and it tells Claude how to choose within that cap.

Claude picks a primary scaffold first. It adds a second only if that second one contributes a genuinely different mode. If the second covers the same cognitive ground as the first, Claude drops it. The limit of two is therefore a ceiling rather than a target. Applying the test, the department head asks whether the second support works in a different mode, and removes it if it only repeats the first.